Reviewing a colleague's pull request, Farah notices a mismatch. The ready-made deployment scripts for their Claude Code sign-in service grant invoke rights to everyone, while the manual command she tested last week made no such grant.

Both behaviors are defaults for Claude apps gateway on Cloud Run. The reference assets in `examples/gateway/gcp` of the `anthropics/claude-code` repository match the example `gcloud run deploy` command in two ways: ingress defaults to `internal`, and no load balancer is created. They differ in how unauthenticated requests are admitted. The command uses `--no-invoker-iam-check`, whereas the assets default to granting `allUsers` the `run.invoker` role.

Cloud Run has to admit such requests one way or the other, because the gateway runs its own OIDC sign-in and its clients send no GCP token. The assets are working examples to review and adapt, so Farah asks her colleague to choose one method and keep ingress restricted.